Answering a question such as "How many users have logged in today?" from BigQuery means working out table schemas and relationships again on every query. Writing the schemas down once, in a file named `references/schema.md`, gives a Claude skill documentation to consult instead. This case is the reference-file example in Step 2 of the skill-creator guide, found in the plugin-dev plugin of anthropics/claude-plugins-official, and the hypothetical skill carries the name `big-query`.